A museum's research team asks an internal assistant questions about exhibition catalogs and archive papers. The curators like the answers, but before quoting one on a wall label they spend an hour hunting for the passage it came from. Kenji, who built the assistant with Claude, is asked to make the answers checkable.

What he needs is citations: references in an answer that point to the source material. The Claude Cookbook recipe "Citations", published by Anthropic in March 2024, enables Claude to provide detailed source citations when it answers document-based questions. The purpose is verification, which is exactly the curators' problem.

Kenji finds the recipe at platform.claude.com/cookbook, where it is tagged both Responses and RAG & Retrieval, and applies it to his catalog questions. A curator can then check an answer against the cited source.